**Q: I'm new to prompting. I write what feel like clear instructions, and Claude sometimes reads them differently than I meant. Should I just keep rewording?**

Try adding examples to the prompt. The Claude documentation that served as the knowledge base for the Claude Cookbook guide "Retrieval augmented generation" (published July 2, 2024) names this as a key benefit: including examples helps reduce Claude's misinterpretation of instructions. If you ask Claude to summarize bug reports, for instance, include a sample report next to the kind of summary you want, so the instruction comes with a concrete case. The practice of giving examples in a prompt is called multishot prompting, and you can set the examples apart by wrapping them in `<examples>` XML tags.